An interior-design assistant writes one log line per attachment: an identifier followed by a kind. The loop was written when sessions held only uploaded floor plans and assumes that every item has an identifier. Newer sessions also include a memory store.

In Claude Managed Agents, the things attached to a session are its resources, and a memory store entry among them has no `id`. Ruby code that prints IDs therefore skips such entries by checking `type`:

```ruby
listed = client.beta.sessions.resources.list(session.id)
listed.data.each { |entry| puts "#{entry.id} #{entry.type}" unless entry.type == :memory_store }
```

`client.beta.sessions.resources.list` takes the session ID, and the entries are found in `data`. The comparison uses the Symbol `:memory_store`. A check against the String `"memory_store"` would never match a Symbol in Ruby, so the filter would let the entry through.